**Found `depl_01xyz` in our logs. What kind of ID is that?**

*And what fields would that object have had when it was made?*

The `depl_` prefix marks a deployment in Claude Managed Agents, the beta object that runs an agent on a cron schedule (header `managed-agents-2026-04-01`). An example creation response looks like this:

```json
{
  "id": "depl_01xyz",
  "status": "active",
  "paused_reason": null,
  "schedule": {
    "type": "cron",
    "expression": "0 20 * * 5",
    "timezone": "America/New_York",
    "last_run_at": null,
    "upcoming_runs_at": ["2026-05-09T00:00:00Z", "2026-05-16T00:00:00Z", "2026-05-23T00:00:00Z"]
  }
}
```

In that example the status is `"active"` and `paused_reason` is `null`. The `schedule` echoes the `type`, `expression` and `timezone` that were sent, and it adds `last_run_at` (here `null`) plus `upcoming_runs_at`, the next fire times.